A dashboard for a translation-review service charts "reasoning per job" by counting characters in the visible reasoning text and dividing by four. The owner doubts the chart and wants the real figure for requests to Claude Opus 4.5, each sent with a 12,000-token allowance.

The response already carries it. With extended thinking (`thinking.type: "enabled"` plus `budget_tokens`, a deprecated setting for earlier models), the field `usage.output_tokens_details.thinking_tokens` shows how many thinking tokens Claude used. In Python:

```python
response = client.messages.create(
    model="claude-opus-4-5-20251101",
    max_tokens=16000,
    thinking={"type": "enabled", "budget_tokens": 12000},
    messages=[{"role": "user", "content": "Compare these two renderings of the slogan."}],
)
print(response.usage.output_tokens_details.thinking_tokens)
```

Charting the budget itself would mislead, because it is a target and Claude Opus 4.5 can stop well short of it. The reported count is what to look at when tuning the budget.